**`bash_20250124` hands execution to your application**

`bash_20250124`, the bash tool on Claude Platform, belongs to the category of client tools, whose calls are carried out by the developer's code and not by Claude. Once the tool is included in a Claude API request, Claude can answer with a `tool_use` block that names a shell command. Nothing has run at that point. The developer's application executes the command in a bash session that it owns, then reports the output back to Claude inside a `tool_result` block.